A spreadsheet column tracks when each Slack token runs out for a community-garden volunteer coordinator, and the Go developer would rather record the date alongside the token itself. She is unsure whether to send it as text or as a number.

For an MCP OAuth credential stored in a Claude Managed Agents vault (the store of credentials for MCP servers), the expiry is the `ExpiresAt` field. The Go SDK takes a time value wrapped in `anthropic.Time(...)`. The form is identical when the credential is created with `client.Beta.Vaults.Credentials.New` and when it is changed with `client.Beta.Vaults.Credentials.Update`.

```go
create := &anthropic.BetaManagedAgentsMCPOAuthCreateParams{
    MCPServerURL: "https://mcp.slack.com/mcp",
    AccessToken:  "xoxp-...",
    ExpiresAt:    anthropic.Time(time.Date(2026, time.April, 15, 0, 0, 0, 0, time.UTC)),
    // Refresh is set here as well
}

update := &anthropic.BetaManagedAgentsMCPOAuthUpdateParams{
    AccessToken: anthropic.String("xoxp-new-..."),
    ExpiresAt:   anthropic.Time(time.Date(2026, time.May, 15, 0, 0, 0, 0, time.UTC)),
}
```

Each struct is the `OfMCPOAuth` variant of its call's `Auth` union.